Told to stay away from another participant for a set time after an incident in anthropics/claude-code-playground, the Anthropic DevRel team's Claude Code repository on GitHub, a data analyst asks whether she can still message that person on social media. She cannot. Her case is a Warning, level 2 of the Community Impact Guidelines in the repository's Code of Conduct, which applies to a violation through a single incident or a series of actions. The consequence is a warning with consequences for continued behavior, plus no interaction with the people involved for a specified period of time. That restriction includes unsolicited interaction with those enforcing the Code of Conduct, and it covers community spaces as well as external channels like social media. Violating these terms may lead to a temporary or permanent ban.